A scaffold block, in the math worksheets of Anthropic's `k12-lesson-differentiation` skill, is a support attached to one particular problem. Any problem N may have at most one. The block sits directly above its problem, begins "For Problem N — ...", and appears on the Below tier worksheet only. Its use follows the fade set out in R4 and R7, two of the skill's eight differentiation rules for math.